A graduate student is porting a LlamaIndex experiment with Claude from a Jupyter notebook into an ordinary Python script. At the top of the notebook are two setup lines that she copied without understanding, and she wonders whether the script needs them too.

The lines come from the Claude Cookbook recipe "Multi-document agents" (published March 2, 2024):

```python
import nest_asyncio
nest_asyncio.apply()
```

They are necessary only in a Jupyter notebook. Jupyter already runs an event loop behind the scenes, so starting another loop to make async queries produces nested event loops. Nesting is normally not allowed, and the recipe uses `nest_asyncio` to permit it for convenience. The student keeps both lines in her notebook version and can drop them from the standalone script, which does not run inside Jupyter.